Sending a new Messages API request does not always reset Claude's web fetch count. When the final message holds nothing but `tool_result` blocks, or when the request picks up after `pause_turn`, it belongs to the same turn, and earlier fetches carry over. Those made from code execution through dynamic filtering (code-based filtering of fetched content) are not carried over. The allowance being tracked across these requests is the `max_uses` value on the `web_fetch` tool.